A platform administrator's CI system collects artifacts from one fixed folder, and his script keeps hunting for the newest timestamped directory after each plugin test run. He also wants to decide whether the report leaves the machine.

`claude plugin eval` in Claude Code (v2.1.269 or later) covers both needs. It writes `aggregate-result.json` and `report.html` to `<eval dir>/results/<timestamp>/` by default, and `--output-dir <dir>` sends them elsewhere. `--no-publish` keeps the HTML report local.

```bash
claude plugin eval . --output-dir ./artifacts --no-publish
```

The opposite flag, `--publish-report`, publishes the report even in situations where it would stay local by default, such as a run that a Claude Code session started. He would use that one when he asks Claude to run the suite and wants the report published.